**I set up CMEK on Claude Enterprise last month and the key got checked automatically. Now on Claude Platform I added a key and no check ran. Bug?**

That's expected, because the two products test a customer-managed encryption key (CMEK) differently. Claude Enterprise runs its check right after you click **Add**, and it can take up to 30 seconds.

Claude Platform leaves the check for you to start. Find your Google Cloud KMS key in the **Encryption keys** list in the Claude Console and click **Verify** next to it. A passing check shows **Connected**, and a failing one shows **Connection failed**. One cause of failure is a key that lacks the label `anthropic-org-<ORGANIZATION_UUID>` set to `true`, with the organization ID in lowercase.